**Taking a workspace off a federation rule in Go**

Removing a workspace from an organization's federation rule means a DELETE to /v1/organizations/federation_rules/{federation_rule_id}/workspaces/{workspace_id}. The path names two IDs, yet the Anthropic Go SDK method for it, `client.Organization.Federation.Rules.Workspaces.Remove`, has one string argument: the workspace ID. Code copied from a neighbouring `List` or `Add` call would pass the federation rule ID in that position, which is the wrong value. The result type is `*anthropic.OrganizationFederationRuleWorkspaceRemoveResponse`.

```go
// body is an anthropic.OrganizationFederationRuleWorkspaceRemoveParams
res, err := client.Organization.Federation.Rules.Workspaces.Remove(ctx, workspaceID, body)
```